The stale rule in the ONCALL.md template of Anthropic's On-Call Kit reads "Stale takes three legs, never silence alone". A stale incident is an open one that looks abandoned. Leg 1 is that the record or thread has been quiet for at least a team-set period, shown in the template as the placeholder `{{24h}}`. Leg 2 is that nothing in the alert channels named the incident in the last hour. Leg 3 is that its specific symptom is absent from current data, and this leg counts only if the relevant run or window actually completed, since "not failing yet" is not "passing".